The team snapshot in the Common Room plugin's manager-report skill answers "how's my team doing?" It begins with `actions` by `["rep","week"]` over the last 8 weeks, including the current partial week, and Claude is told to read that context before flagging anyone. Next come `contactsResearched`, `recordsActioned`, `tasksMarkedDone` and `tasksDisqualified` by rep, sequence sends per rep, `tasksOpen` as of today and a week ago, and previous-period figures for the change column. The result is one table with reps in alphabetical order, then two or three sentences about the team.